**What is the Apollo plugin in the Claude marketplace, and does it work outside Claude Code?**

The Apollo plugin connects Claude to Apollo.io through what its marketplace listing calls a "one-click MCP server integration." The listing names two Claude products that it works with: Claude Code and Cowork, so it is available in Cowork as well as in Claude Code. Once the plugin is added, a user can do four kinds of sales work with Apollo.io from inside Claude. They can prospect for new leads, enrich leads with contact and company details, load outreach sequences, and query sales analytics. The plugin is installed from its page in the Claude plugin marketplace with the "Add to Claude" button.